**Worked example: reading an On-Call Kit paging-log entry line by line**

The template `templates/paging-log.md` in anthropics/oncall-kit, Anthropic's unmaintained reference kit for running Claude in an incident channel, defines this entry format, with sample values inside the placeholders:

```
## {{ts}} · {{signal}} · DECISION: {{page @handle / no-page → morning log}}
- Values: {{error rate 3.4%, sustained 7 min (threshold >2% / 5 min)}}
- Clause: {{which paging-table row tripped, or which exemption applied
  ("deploy window 10:00–10:20 — exempt")}}
- Ambiguity: {{none / "borderline — resolved toward paging per the
  tier-ambiguity rule, because …"}}
- Ladder: {{paged 02:14 → acked 02:19 by a human / no ack by {{02:29}} →
  escalated once to @{{group}} → terminal step taken: {{…}}. Partial
  states get their own lines: ack-then-silence nudge, re-fire-after-ack
  (new decision, new entry), page-unconfirmed → fallback path.}}
- Links: {{alert, thread, incident record}}
```

Take the sample error-rate alert. The heading gives when it happened, which signal fired, and one of two decisions: a page to a named handle, or no page and a route to the morning log.

Values sets the observation beside the limit. Here the error rate was 3.4% for 7 minutes, against a threshold of more than 2% for 5 minutes. Clause then names the reason for the outcome, which is either the row of the paging table that tripped or the exemption that applied, such as a deploy window from 10:00 to 10:20.

Ambiguity holds "none" when the call was not borderline. A borderline call is instead noted as resolved toward paging under the tier-ambiguity rule, followed by the reason.

Ladder follows the escalation. In the sample, the page went out at 02:14 and a human acknowledged ("acked") it at 02:19. Had nobody acked by 02:29, the field would show one escalation to a group and then the terminal step taken.

Links closes the entry by pointing to the alert, the thread and the incident record.